`stopReason()` on a Claude Java SDK response is the value to inspect for a refusal, meaning a request that Claude declined. The comparison target is `Optional.of(StopReason.REFUSAL)`, with `StopReason` imported from `com.anthropic.models.messages`. When the two are equal, the same response also includes structured refusal information, which is read through `stopDetails()`.

```java
if (response.stopReason().equals(Optional.of(StopReason.REFUSAL))) {
    response.stopDetails().ifPresent(details -> System.out.println("Refused: " + details));
}
```